OpenSSL 1.1.1 or later is one requirement of the MCP tunnels quickstart on Claude Platform (research preview), where it generates the CA and server certificate. macOS and most Linux distributions come with it preinstalled. On Windows it is a separate install, and the `openssl` binary must be on the `PATH`. The quickstart has two other requirements: Docker and Docker Compose on a machine with outbound internet access, and a role in the Claude Console that can manage MCP tunnels.